**`BetaManagedAgentsMemoryStore` fields**

`BetaManagedAgentsMemoryStore` is the object that the Claude API returns from the beta endpoint `POST /v1/memory_stores`. It describes a memory store, a named container for agent memories. Its fields are `type` (always `"memory_store"`), `id`, `name`, `description`, `metadata`, `created_at`, `updated_at` and `archived_at`. The timestamps use RFC 3339, and `archived_at` may be `null`. The `id` is unique, looks like `memstore_...`, and is the value used to attach the store to a session.